Where in a stream loop does a paused Claude Managed Agents tool call get its answer? At the event for that call. An Anthropic Java SDK client (beta API) replies when it handles the tool use event or MCP tool use event whose evaluated permission is `ask`. When the session goes idle with the stop reason `requires_action`, the loop just keeps streaming. Reconnected clients follow the same rule.

```java
if (event.isAgentMcpToolUse()) {
    var call = event.asAgentMcpToolUse();
    if (call.evaluatedPermission().equals(Optional.of(BetaManagedAgentsAgentEvaluatedPermission.ASK))) {
        // send the allow or deny confirmation for call.id() here
    }
}
```